The IT lead at a chain of furniture showrooms has staff who use Claude inside spreadsheets, slide decks and their inboxes. Some of the company's files and messages carry labels, and he asks where exactly Claude can be told to leave those alone.

Sensitivity label blocking, on the Claude Enterprise plan, answers this. His organization picks which Microsoft Purview sensitivity labels to block. Claude then won't read files and email carrying those labels in two places. One is the Microsoft 365 connector. The other is Claude for Word, Excel, PowerPoint, and Outlook, with a condition attached: members must sign in with an account in the company's Claude organization. For the showroom staff working in those four apps, the sign-in account is therefore the thing to check. The blocking is best-effort in both places.